An editor at a publishing house has Claude make small fixes to Word files most days. Occasionally a manuscript needs tracked changes, which take much more explanation, and he would rather keep that material out of routine jobs.

"Conditional details," the third progressive disclosure pattern in the skill-creator skill from Anthropic's financial-services GitHub repository, suits him. Progressive disclosure means a skill loads content in stages to manage context. In this pattern the skill's main file, SKILL.md, shows basic content and links to advanced content:

```markdown
# DOCX Processing

## Creating documents

Use docx-js for new documents. See [DOCX-JS.md](DOCX-JS.md).

## Editing documents

For simple edits, modify the XML directly.

**For tracked changes**: See [REDLINING.md](REDLINING.md)
**For OOXML details**: See [OOXML.md](OOXML.md)
```

The guide states that Claude reads REDLINING.md or OOXML.md only when the user needs those features. A simple edit uses just the basic instruction.